Raising effort to `xhigh` or `max` on Claude Opus 5 removes the option of running without thinking. A Ruby application that lets callers choose both an effort level and a "no thinking" switch has to guard against that pair, because the Claude API returns a 400 for it. With effort at `high` or any lower level, Claude Opus 5 accepts the switch. In the Anthropic Ruby SDK that switch is written as `thinking: { type: "disabled" }`.